**One acceptance of the end-customer ZDR terms: where does it happen, and what does it miss?**

*Our organizations are already linked in Anthropic's Verification Portal. I figured any admin could accept from any of them and every organization would be covered.*

Both halves of that need adjusting. For linked organizations, the admin accepts the terms for offering zero data retention (ZDR) to end customers once, in an organization on the Claude API. The acceptance then extends to every linked organization set to **Customer use**, with one exception: HIPAA-ready organizations aren't covered, even when they're linked and set to **Customer use**. Before the admin accepts, list your linked organizations and note each one's setting and whether it's HIPAA-ready, so you know which ones the acceptance reaches.